**Wrote `model="claude-opus-5-6"` in my first Python `agents.create` call for Claude Managed Agents. It worked, but what speed did I get, and how do I add options later?**

You got `standard` speed. In Managed Agents (beta), the bare string is the shortest way to pick a model when creating an agent, and it names only the model. Once you want `speed`, `effort` or `inference_geo`, replace the string with the config object and move the model name into its `id` field:

```python
# short form, standard speed
model="claude-opus-5-6"

# config object form
model={"id": "claude-opus-5-6", "effort": "high"}
```

Either value is valid for `model` in `client.beta.agents.create`. The string has no room for the three settings, so any of them requires the object.